The quality checklist for Step 2 of the clinical-trial-protocol skill (anthropics/healthcare repository) covers consistency and grounding as well as length. Claude verifies that the synopsis table matches the objectives/endpoints table. It also checks that the study design rationale references the findings of Phase 1, the skill's earlier research step, and that the background section draws on that research extensively. A further item confirms that intervention-specific terminology, device versus drug, is used correctly.